**What fields do I need to describe my own function to Claude? Can I skip the description?**

You can skip it, but including it is strongly recommended. In the Claude API's `tools` array, a client tool (one that you run yourself) is defined by a `name`, an optional `description`, and an `input_schema`. The `input_schema` is a JSON schema for the `input` shape that the model will produce in `tool_use` blocks, the content blocks that represent its use of a tool.

```json
{
  "name": "get_stock_price",
  "description": "Get the current stock price for a given ticker symbol.",
  "input_schema": {
    "type": "object",
    "properties": {"ticker": {"type": "string"}},
    "required": ["ticker"]
  }
}
```

Server tools, such as the web search tool, are the other type of tool. Each server tool has its own behavior, so this description applies to client tools.